**Two lists, one rulebook**

An agent in Claude Managed Agents (beta) can name previously created agents in two places inside a `multiagent` block of type `multiagent_20261001` (not available on Amazon Bedrock). `subagents.predefined_agents` holds the agents it delegates to directly. `workflows.predefined_agents` holds the agents available to a dynamic workflow, a program the agent writes to run many agents in the background. The lists are separate, yet four rules govern both.

| Rule | `subagents.predefined_agents` | `workflows.predefined_agents` |
| --- | --- | --- |
| Size | Up to 20 unique agents | Up to 20, counted separately |
| Listed agent has `multiagent` set | 400 validation error | 400 validation error |
| Update omits the list | Pinned versions kept | Pinned versions kept |
| `inference_geo` mismatch | 400 validation error | 400 validation error |

Size is the rule most easily misread. Twenty is a ceiling for each list, and it counts distinct agents, so the lead may call several copies of one subagent as long as the session's thread limit allows.

Depth is fixed at a single level. A create or update request fails if either list references an agent that itself orchestrates others through `multiagent`.

Versions are pinned in each list. An update to the lead that doesn't send a list leaves the versions already pinned for it as they were.

Inference geography is the rule that spans both lists at once. It is pinned through `inference_geo` in the `model` of an agent definition. Either the lead and all agents in both lists pin the same value, or no agent pins any. A workflow agent with a pin beside an unpinned lead is a mismatch. The check runs when the agent is saved and again when a session-create override changes a pin.